For a language model to call tools, get the results back and keep the conversation going inside a single request flow started by a Model Context Protocol (MCP) server, two things are needed. The client must have declared the `sampling.tools` capability, and the server must put a `tools` array in its sampling request. A `toolChoice` configuration can accompany the array but is optional. This is tool use in MCP Sampling, a feature that protocol version `2026-07-28` deprecates.